**Q: I assumed the budget skill in TikTok Ads Optimizer - Automations.app just looks at total spend and then changes my TikTok budgets. Is that how it works?**

No, on both counts. The skill is called `tiktok-ads-auction-budget`, and the plugin's listing in the Claude marketplace says it reviews four things: TikTok spend pacing, bids, learning status and marginal cost. That review comes first, before any budget change is suggested. The changes are also proposed: the skill's stated job ends at proposing them, and the 11 agent skills included in TikTok Ads Optimizer - Automations.app are described as read-only.